**`status` decides how to read the rest of `content_scan`**

`status` in the Plugins API `content_scan` object gives the state of a plugin version's content scan, and the other fields depend on it. Under `errored`, the object carries no `assessment`, and `reason` explains why the scan produced no result. It is not a concern about the plugin's files. This Python function branches on `status` before it uses `reason`:

```python
def describe(content_scan):
    if content_scan is None:
        return "not scanned"
    if content_scan["status"] == "errored":
        # no assessment here; reason explains the error
        return f"scan error: {content_scan['reason']}"
    return content_scan["status"]
```